Having written a specification for a library book-lending app, Priyanka is stuck on the next step. She needs the agent to work on her app rather than the default one, and she doesn't know how to say so when starting it.

In the Long-Horizon Coding Agent Demo, an archived Anthropic repository built for AWS re:Invent 2025, a custom project is started by passing its name to make through the `PROJECT_NAME` variable:

```bash
make launch PROJECT_NAME=myapp

make launch-local PROJECT_NAME=myapp
```

Here `myapp` is only a placeholder. Priyanka replaces it with the name of the directory she created under `prompts/`. This works because the agent uses `PROJECT_NAME` to find build plans, loading `prompts/{PROJECT_NAME}/BUILD_PLAN.md`. Left unset, the variable falls back to `canopy`, the demo's default app.